# Edge cases and caveats in Zoom usage calculations

Usage reporting code has to cope with missing baselines, open-ended volumes and short histories. The "Minutes Calculation for Billing" guide, part of the partner-built Zoom plugin in anthropics/knowledge-work-plugins, handles each of these in its Video SDK examples, which measure participant-minutes (each participant's session duration, summed).

Percentage change needs a nonzero baseline. The guide's year-to-date example finds month-over-month growth as `(curr - prev) / prev * 100` and formats it to one decimal with a percent sign, but substitutes `'N/A'` when the previous month's usage is zero:

```javascript
growthRate: prev > 0 ? ((curr - prev) / prev * 100).toFixed(1) + '%' : 'N/A'
```

The function `getYTDComparison()` guards its year-over-year figure the same way. It compares year-to-date participant-minutes with January through the current month of the prior year. A prior-year total of zero makes the change `null`, which is reported with a longer message:

```javascript
yearOverYearChange: yearOverYearChange !== null 
  ? yearOverYearChange.toFixed(1) + '%' 
  : 'N/A (no prior year data)'
```

Pricing has its own boundary. The cost calculator's `PRICING_TIERS` array ends with a tier that has no upper limit, so all remaining minutes receive a rate:

```javascript
{ upTo: Infinity, pricePerMinute: 0.0025 }
```

That rate, like the other per-minute rates in the array, is labeled an example, and the guide tells readers to check current Zoom pricing.

Finally, `projectAnnualUsage(ytdMinutes, currentMonth)` estimates the full year by adding the monthly average times the months left (12 minus the current month) to the year-to-date minutes. It attaches a confidence label that rises with the month number:

```javascript
confidence: currentMonth >= 6 ? 'high' : currentMonth >= 3 ? 'medium' : 'low'
```